A florist's PHP storefront has an ordering assistant that thinks, checks stock through a tool, and streams its replies. Claude refused midway through one reply, and a backup model finished it. The developer needs to know which leftovers from the first model the SDK clears on the next request.

The PHP SDK's client-side fallback middleware (beta), `RefusalFallbackMiddleware`, does part of the cleanup. It removes `fallback` blocks, the markers for each handover between models, from the history. From a turn that has such a marker, it also removes unanswered `tool_use` blocks, and only on streaming requests.

The developer leaves out the other blocks. For reference, the C#, Go, and Java versions remove these from before the last `fallback` block: thinking blocks, `connector_text`, every `tool_use`, and each `server_tool_use` with no result. The PHP clients for Amazon Bedrock (`bedrock-mantle`) and Microsoft Foundry have no beta namespace, so the retry there is hand-written.